**The `/plugin` Marketplaces auto-update toggle in Claude Code**

The auto-update toggle under `/plugin` **Marketplaces** turns automatic updates on or off for one plugin marketplace. It writes `autoUpdate` to that marketplace's entry in `known_marketplaces.json`, the file under `~/.claude/plugins/` where Claude Code records each marketplace it has fetched. When your user, project, or local settings also declare the marketplace under `extraKnownMarketplaces`, the toggle writes `autoUpdate` to that declaration as well.